**I switched off my agent's memory store as an experiment, re-ran the eval, and the score hardly moved. Is that good news?**

Not if the memory store is what you intend to tune. Disabling a mechanism and re-running is the check for whether an eval depends on that mechanism, and yours just failed it. A score that barely drops means the eval isn't measuring the thing you're working on. In a hill-climb on a Claude-powered app, where you edit, re-run a fixed eval and repeat, no amount of tuning on that mechanism would show up in the number. If you have a choice of evals or slices, climb on one where turning the mechanism off clearly hurts the score.